Sofia coaches a running club and is teaching herself Python. She records her training sessions in a single long sheet and adds up the totals by hand every Sunday. She would like to see how a script could build a better log.

The Workout Tracker example in Anthropic's Claude Agent SDK Excel Demo is a close match. It creates a fitness log with automatic summary statistics and multiple sheets. The script sits in the demo's `agent/` folder and needs Python 3.9+. With a virtual environment activated and `pip install -r requirements.txt` completed in that folder, she runs:

```bash
python create_workout_tracker.py
```

Sofia can open the resulting workbook and read the script beside it to learn how the sheets were generated. Like the rest of the Excel Demo, the example is for local development only and should not be deployed to production or used at scale.